`autoUpdaterEnforcementHours` and `installedUpdateEnforcementHours` are Claude Desktop managed configuration keys that affect the restart for an update. In v5.11492.0 (2026-11-12) their unset behavior changed on macOS. With no number set, the restart also waited while the keychain was locked, for up to 72 hours. With a number set, a locked keychain did not delay the restart.